Claude Tag's triage judgment appears in a Claude Academy example with four escalations posted on one Tuesday, each answered in its own thread. Claude rated one of them P1 because three related reports had come in, and for that reason it mentioned Zoe, the person who receives the P1 pages. It also flagged a ticket as a likely duplicate. Claude did not merge the tickets itself; that step was left to a support agent.